Jobs that draw on multiple tools and demand a series of judgment calls are the ones Anthropic singles out when advising Claude Cowork users to save Claude Fable 5 for their most important work. The reason is cost: this model thinks for longer and takes up more of the usage limits. Anthropic says the trade may pay off where a task is time-consuming or where getting it wrong would be costly.